**Terraform refuses to replace one of my Anthropic resources, and destroy fails too. I never turned on any protection. What's going on?**

Check `deletion_protection`. In the Anthropic Terraform provider (`anthropics/anthropic`, in beta), it is on by default, so a resource can be protected without you having set anything. Destroying a protected resource fails, and so does replacing it.

The way through takes two steps. First run a separate apply that turns protection off for that resource. Then run the destroy or the replacement. Review the plan beforehand, and if you're acting for someone else, get their agreement before disabling protection.

Not every resource type has `deletion_protection`, so don't count on it everywhere. Check a type's Terraform Registry page before relying on it.